Five services at a travel booking company share one Claude API workspace. The platform lead has standardized on US-only model processing, and today he enforces it by reading pull requests and checking that nobody asks for a different geography.

A workspace setting can do that check. `allowed_inference_geos` restricts which inference geos, meaning the geographies where model inference runs, a workspace can use. If a request specifies an `inference_geo` that is not in the list, the API returns a 400 error.

With only `"us"` allowed, a service that sends `inference_geo: "global"` fails with a 400 error, so the mistake shows up at call time. The lead should also set `default_inference_geo` to `"us"`, because the default must be one of the allowed geos. The `inference_geo` parameter is supported on Claude 4.6 and later models. On Claude Models on Google Cloud (Anthropic managed), these workspace settings are read-only.